**Microsoft Purview sensitivity labels (MIP labels) in the Compliance API**

Microsoft Purview sensitivity labels, also called MIP labels, appear in the Compliance API for uploaded files. The Activity Feed shows the labels of files that members upload to a chat or a project. Two more places can return labels for files in chats: the file metadata endpoint and the chat messages endpoint. Label support was added on December 9, 2026, and is in beta for Claude Enterprise organizations.